**Q: All my project files are in my WSL home directory. How can I get Claude Desktop on 3P, running as the Windows app, to work on them?**

There are two routes for files inside Windows Subsystem for Linux (WSL). The first is to map the distribution's UNC path to a drive letter and attach that mapped drive as a workspace folder. The path takes either form:

```
\\wsl$\<distro>
\\wsl.localhost\<distro>
```

The second is to copy the files to a local Windows folder and attach that.

Mapping is needed because Claude Desktop on third-party (3P) doesn't support raw UNC paths. Shell commands reach a mapped drive only if it was mapped and reachable when the sandbox VM started; otherwise just the file tools work there.